**How many delegates can I list for a Claude Managed Agents agent, and is that list everything it can hand work to?**

Up to 20, and by default the list is not everything. On the `multiagent_20261001` type, the list is called the roster, and it is optional:

```python
multiagent={
    "type": "multiagent_20261001",
    "subagents": {"type": "enabled", "predefined_agents": [...]},
}
```

Beside it sits `subagents.inline_agents`, which defaults to `{"type": "enabled"}`. While that default holds, the agent can also delegate directly to agents that it defines itself. Setting it to `{"type": "disabled"}` limits direct delegation to the roster, which must then contain at least one agent, or the request returns a 400. The type needs the `managed-agents-2026-04-01` beta header, which the Python SDK sends automatically. Amazon Bedrock takes only the `coordinator` type.